`output_dtype` is the parameter through which supported Voyage AI embedding models enable quantization. Quantization means converting high-precision values, such as 32-bit single-precision floats, into lower-precision formats. The parameter accepts five values: `float`, `int8`, `uint8`, `binary`, and `ubinary`. Moving to 8-bit integers reduces storage, memory, and costs by 4x, while moving to 1-bit binary values reduces them by 32x. Support for each data type depends on the model.